An office manager at a small architecture studio keeps a short inventory of every add-on the partners connect to Claude. One partner records client meetings on a Bota device and wants to reach them from Claude, so the manager needs to write down what the connection actually exposes.

The add-on is Bota, a plugin on the Claude marketplace for searching, reading and playing back Bota recordings and transcripts. Its listing names five tools:

- `fetch`
- `list_recordings`
- `search`
- `get_recording_media`
- `get_recording_audio`

Those five names are the entry for the inventory. The manager can add one more note beside them: Bota is read-only, so Claude can search, read and play the partner's recordings but can't change, share or delete them.